**What must be in place before `uplift` for a version bump?**

The code-modernization plugin's `modernize-preflight` command requires Check 3 (build toolchain) green for the target version, then asks three more questions. Is the source runtime present too? Both runtimes allow a true dual run, while target-only degrades equivalence to recorded outputs. Is the ecosystem's migration tool installed (`upgrade-assistant`, OpenRewrite, `pyupgrade`, `ng`)? If not, the verdict is Ready-with-gaps and the delta catalog is Claude-derived only.

Finally, did Check 6 find inbound consumers, meaning outside code that depends on yours? That is also Ready-with-gaps, but it is the gap that matters most. `brief` must give each shared node an explicit transition decision, and `uplift` will not migrate a shared node in place without one.